**Our legal team might want changes to the BAA wording. How does that affect how we get HIPAA-ready access to the Claude API?**

It determines which of two setup paths you take. If Anthropic's standard Business Associate Agreement (BAA) is acceptable, an eligible organization can enable HIPAA readiness directly in the Claude Console. If you require a negotiated BAA, work with your account team instead.

Two conditions can narrow the choice. The self-serve Console configuration isn't available to an organization with a zero data retention (ZDR) arrangement; the HIPAA Implementation Guide explains how the BAA applies in that case. Neither path is open if Anthropic has a record that the organization doesn't process protected health information (PHI). Settle the legal question first, since enabling HIPAA readiness is permanent.